A logistics team moved its route-analysis agent from Anthropic's containers to its own servers. They copied over the list of permitted hosts from the old configuration and expected it to keep restricting outbound traffic.

In Claude Managed Agents (beta), that list belongs to the `networking` block of an environment, the template that defines a session's container. The block does not apply when the environment uses `config: {type: "self_hosted"}`. Tools execute in a container the team controls, so the team controls egress too, and any outbound limits have to be set in its own infrastructure.

Two other things need a second look during the move. Resource mounting for `file` and `github_repository` resources behaves differently in a self-hosted environment than in a `cloud` one, and so do memory stores. The team should check each of those before assuming that the cloud setup carries over.